To let people use Sign in with Google in Claude Desktop on 3P rather than a credentials file, an administrator supplies the client ID of a Desktop-app OAuth client. The setting that takes it is `inferenceVertexOAuthClientId` ("Google OAuth client ID", a string, since 1.2581.0). Set through an MDM profile, the local configuration file or the Enterprise Admin Console, it needs no approval. Sent by a bootstrap server, it waits for user approval by default, except where machine-scoped device management set the server's address; `trustBootstrapDelivery` overrides that default.